A freelance Python programmer is asked to add a field to some structured text that a startup script assembles from variables, and she is puzzled by the doubled brackets already there. The script is `bedrock_entrypoint.py` in Anthropic's Long-Horizon Coding Agent Demo, the archived riv2025-long-horizon-coding-agent-demo repository built for AWS re:Invent 2025.

The doubling is deliberate. When `bedrock_entrypoint.py` constructs JSON strings inside Python f-strings, curly braces must be double-escaped as `{{` and `}}`. An f-string uses single braces to insert values, so a brace that belongs to the JSON itself has to be written twice. The demo's onboarding guide notes that this has caused bugs and tells developers to be careful when modifying that file. She keeps the existing doubled braces and writes any new literal JSON brace as `{{` or `}}`.